**The "Account managed by AWS" indicator in the Claude Console**

**Account managed by AWS** is an indicator at the bottom-left of the Claude Console sidebar. It appears when you sign in from the AWS Console, and the Console then scopes to your Claude Platform on AWS organization. The site is the standard Claude Console at `platform.claude.com`. It offers usage analytics, cost breakdowns, rate limit visibility, and workspace management, plus pages for files, Agent Skills, batch jobs, and Claude Managed Agents resources: agents, sessions, environments, credential vaults, memory stores, and webhooks.